Setting `user_ids[]` on `GET /v1/compliance/apps/sessions/remote` (Compliance API, Claude Enterprise only) restricts the list to sessions owned by the named users. The parameter takes 1–10 IDs, obtained from List organization users. Because it is matched against the owning user, every agent-owned session drops out as soon as it is set, including a Claude Tag session started by a Slack mention. An export meant to contain those sessions leaves the parameter off.